**Resumable Messages: beta header and model list?**

The feature is in beta on the Claude API, and its beta header is `resumption-2026-10-08`. Fourteen models support it, including its handling of refused turns:

- Fable: claude-fable-5-2, claude-fable-5-1, claude-fable-5
- Mythos: claude-mythos-5-2, claude-mythos-5-1, claude-mythos-5
- Opus: claude-opus-5-6, claude-opus-5-5, claude-opus-5, claude-opus-4-8
- Sonnet: claude-sonnet-5-6, claude-sonnet-5-5, claude-sonnet-5
- Haiku: claude-haiku-5-5

Among these, claude-opus-4-8 is the only version 4 model, and claude-haiku-5-5 is the only Haiku model. Because it is a beta, it is provided under your agreement with Anthropic, such as the Commercial Terms of Service, and the Beta Services section of the Service Specific Terms.